Kenji's gateway address in the Claude desktop app points at `localhost` on his laptop. Local work is fine, but when he opens an SSH session to a build server, the gateway cannot be used.

The cause is where the connection starts. An LLM gateway is a proxy between Claude Code and the model provider, and in an SSH session from the desktop app with a gateway configuration, the remote machine connects to that gateway itself. A gateway at `localhost` on Kenji's computer therefore doesn't work for SSH sessions. Such sessions also require Claude Desktop v1.40609.0 or later and a host listed in `sshHostAllowlist`.

Kenji needs a gateway address that the build server can reach. He can also run the Claude Code CLI on the remote host, with `ANTHROPIC_BASE_URL` and the gateway credential set on that machine.